When a Claude API application moves from an older model to Opus 4.6 or later, or to Sonnet 4.6 or later, its thinking configuration should change with it. The older models use type `enabled` together with a `budget_tokens` number: `thinking: {type: "enabled", budget_tokens: N}`. Opus 4.6+ and Sonnet 4.6+, along with Fable and Mythos 5/5.1/5.2, use adaptive thinking, written `thinking: {type: "adaptive"}`. A Python SDK request to Claude Opus 5.6 shows the newer form:

```python
with client.messages.stream(
    model="claude-opus-5-6",
    max_tokens=64000,
    thinking={"type": "adaptive"},
    messages=[{"role": "user", "content": "Review this schedule"}]
) as stream:
    message = stream.get_final_message()
```